A bookkeeper's small app sends receipt photos and scanned invoices to the Claude API. She assumed a nearly blank receipt would be cheap to process and is surprised that a high-resolution shot of three printed lines uses thousands of input tokens.

The Claude API tokenizes images and PDFs by pixel area, at roughly one token per 28×28 patch. Cost therefore scales with resolution, not with how much information the picture holds. In the Claude Cookbook's cost optimization guide (August 9, 2026), a request with a 2048×1536 photo counted 4,088 tokens, and the same photo at 960×720 counted 928.

Her lever is pixel count: downscale each image to the minimum resolution the task needs before sending it. Calling `client.messages.count_tokens` in the Python SDK on a message containing the image shows the size before and after.